**When the schema shows column types but no values**

A schema listing for Text to SQL tells Claude that a table has columns such as `name (TEXT)` and `hire_date (DATE)`, but it shows none of the stored values. A developer who wants Claude to have more context about how the data is structured and what it contains can try adding a few rows of real data to the prompt next to the schema. Anthropic's Claude Cookbook raises this idea in its Text to SQL guide, published September 23, 2024 and configured for `claude-sonnet-5-5`, as an option to explore that may help.